**An outbound rule that looks like a blocker**

The IT group at a shipyard drops any outbound connection that skips its web gateway, and that gateway also decrypts TLS. A developer who wants Claude Enterprise to query the yard's dry-dock scheduling server assumes that the project needs a firewall exception first.

An MCP tunnel in Claude Enterprise can work with such a gateway, which is an HTTP forward proxy. Two parts of the tunnel stack, the setup component and the tunnel client, can send their connections to Anthropic through it. A proxy that intercepts TLS is supported, and so is one that doesn't.

Both parts receive the proxy's address in the `HTTPS_PROXY` environment variable, for example `http://proxy.example.corp:3128`. The developer should not mistake the shipyard's gateway for `mcp-proxy`. That name refers to the stack's own proxy, which is separate from the network's forward proxy.